**The `description` field of an outcome event**

`description` is where a `user.define_outcome` event in Claude Managed Agents (beta) says what the task is. A value such as "Build a DCF model for Costco in .xlsx" names the work to be produced, while the separate, required `rubric` field supplies the grading criteria. The platform echoes the event back, and that returned copy includes two fields, `outcome_id` and `processed_at`, that do not appear in the request shown here.

```json
{
  "type": "user.define_outcome",
  "description": "Build a DCF model for Costco in .xlsx",
  "rubric": { "type": "file", "file_id": "file_01..." },
  "max_iterations": 5
}
```